**Finding Claude Tag's actions in a connected service's logs**

Outside Slack, where Claude posts as the Claude app, and code, where the Claude GitHub App is the author, Claude Tag's actions are found in the audit log that each connected service keeps. This trail is general purpose: your organization provisioned the credential, so your security team is already watching the account. For actions Claude took as itself, not through a member's personal connectors, look for the service account created for the connector.